**`members.add` takes the workspace ID first, so `update` and `remove` do too, right? (Anthropic Python SDK)**

No, the order flips. For the Claude Platform Admin API's workspace member methods, `add` takes the workspace ID positionally, but `update` and `remove` take the user ID positionally and the workspace as the `workspace_id` keyword:

```python
import anthropic

client = anthropic.Anthropic()

member = client.organization.workspaces.members.update(
    "user_01WxYzAbCdEfGhJkMnPqRsTu",
    workspace_id="wrkspc_01JwQvzr7rXLA5AGx3HKfFUJ",
    workspace_role="workspace_admin",
)

removed_member = client.organization.workspaces.members.remove(
    "user_01WxYzAbCdEfGhJkMnPqRsTu",
    workspace_id="wrkspc_01JwQvzr7rXLA5AGx3HKfFUJ",
)
```

The first call changes the member's role to `workspace_admin`, and the second takes the member out of that workspace. Both need Admin API credentials, for example an `org:admin` access token in `ANTHROPIC_AUTH_TOKEN` with `ANTHROPIC_API_KEY` unset.